**Turning off `/ship` and `/steward` in Claude Code**

To remove the `/ship` and `/steward` commands from Claude Code, a single switch handles the pair: the environment variable `CLAUDE_CODE_DISABLE_SHIP`, given the value `1`. The minimum version for it is Claude Code v2.1.331. Adding it under the `env` key of a settings file such as `~/.claude/settings.json` makes it apply on every launch of `claude`:

```json
{
  "env": {
    "CLAUDE_CODE_DISABLE_SHIP": "1"
  }
}
```